Asked to compare eight model organisms, a research agent in the Claude Cookbook context engineering tutorial (March 20, 2026) opened just four review documents, the ones that no earlier notes covered. It knew which to skip because it had first listed the `/memories` directory and then read a notes file of about 2,700 tokens saved by a prior session. Afterward it edited that same file rather than starting another. The listing and reading were `view` commands and the edit was a `str_replace` command, all issued to the Claude API's memory tool.